**Design note: how the Claude for Nonprofits fundraising skills make their work checkable**

The fundraising skills in Claude for Nonprofits, used in Claude Cowork, separate what comes from an organization's own materials from what Claude suggested, calculated or could not confirm.

`/grant-reporting` drafts a report to a funder. It sets outcomes against each goal in the award letter and spending against each budget line. Every figure is taken from the organization's documents with its source cited, and any figure that Claude calculated comes with the work shown. Where the report calls for a number or an explanation that the documents lack, a placeholder in brackets marks the gap. For matters that documents can't settle, such as the reason a result fell under its goal, Claude asks the user.

`/funder-and-grant-research` reads the user's documents before posing questions. It then identifies foundations, companies, agencies and individual donors that give to similar causes, along with open grants. Eligibility requirements and deadlines carry a citation to the funder's website, and Claude states when a deadline or grant amount can't be confirmed.

`/org-voice-guide` records an organization's style and tone, its name for the people it serves, and its way of asking for support. It searches for an existing guide first. If none turns up, it builds one from existing materials and the user's answers to its questions, and it labels the guidelines that are Claude's own suggestions.

`/where-things-live` asks where each kind of record is kept, including donor and gift records, grant files and budgets. The full map appears in the chat for correction, and Claude confirms when it is saved to memory. Only the name of each tool or place is stored, without details from the records.